# Worked example: a monthly Claude Code summary per developer

An engineering lead on a Claude Enterprise plan wants September's Claude Code output for each developer. The List User Activity endpoint supplies it, given an API key with the `read:analytics` scope. The `anthropic-version` header is optional. Because `ending_date` is exclusive, the request ends on October 1:

```
GET /v1/organizations/analytics/users?starting_date=2026-09-01&ending_date=2026-10-01
```

The response's `data` array holds `AnalyticsUserActivity` objects. They also include `chat_metrics`, `cowork_metrics`, `claude_apps_tagged_request_count`, `connector_file_download_count` and `connector_file_upload_count`, but this summary needs only `claude_code_metrics`. The Python function below works on one parsed row:

```python
TOOLS = ["edit_tool", "multi_edit_tool", "notebook_edit_tool", "write_tool"]

def summarize(row):
    core = row["claude_code_metrics"]["core_metrics"]
    actions = row["claude_code_metrics"]["tool_actions"]
    accepted = sum(actions[t]["accepted_count"] for t in TOOLS)
    rejected = sum(actions[t]["rejected_count"] for t in TOOLS)
    total = accepted + rejected
    return {
        "commits": core["commit_count"],
        "pull_requests": core["pull_request_count"],
        "added": core["lines_of_code"]["added_count"],
        "removed": core["lines_of_code"]["removed_count"],
        "sessions": core["distinct_session_count"],
        "artifacts": core["artifacts_created_count"],
        "acceptance": accepted / total if total else None,
    }
```

The `core_metrics` object provides commits made, pull requests created, lines added and removed, sessions and artifacts. The `tool_actions` object covers Claude Code's file modification tools, with one entry each for `edit_tool`, `multi_edit_tool`, `notebook_edit_tool` and `write_tool`. Every entry has an `accepted_count` and a `rejected_count` of tool proposals. A developer with 90 accepted and 10 rejected proposals has an acceptance rate of 0.9.

The session figure deserves a note in the report. In date-range mode, and on aggregated rows, `distinct_session_count` adds up per-day distinct counts. That sum matches the true distinct count in practice, since a Claude Code session essentially never crosses a UTC day boundary. The field can be null, so the function passes it through without arithmetic.